**What does `setup renew-cert` sign with, and what options does it take? This is for MCP tunnels.**

It signs with the stored certificate authority (CA). For MCP tunnels on Claude Platform (research preview), `setup renew-cert` issues a new server certificate under that CA and makes no API calls while doing so. It has three flags:

- `--output` names the destination, as `dir:/path` or `k8s-secret:NAME`, and is required outside a Kubernetes pod.
- `--cert-duration` sets the new certificate's validity, with a default of `2160h` (90 days).
- `--renew-before` skips renewal when more than that duration remains, and its default of `0` always renews.

The command belongs to the `setup` binary in the `mcp-proxy` image.